# Code review: a Claude Code launch script pinned to version 1.0.55

The script under review was written for a machine pinned to Claude Code 1.0.55 (July 23, 2025):

```
export CLAUDE_CODE_AUTO_CONNECT_IDE=false
claude --settings ci.json --system-prompt-file prompt.txt
```

**Comment 1: the prompt flag lacks print mode.** Version 1.0.55 added `--system-prompt-file` to override the system prompt in print mode, so the command should include `--print` or `-p`. For an interactive session, the relevant flag is `--append-system-prompt`, which 1.0.51 (July 11, 2025) opened to interactive mode.

**Comment 2: the pin is too old.** Both `--settings`, which loads settings from a JSON file, and `CLAUDE_CODE_AUTO_CONNECT_IDE=false`, which disables IDE auto-connection, were added in 1.0.61 (July 25, 2025). That release also brought `CLAUDE_CODE_SHELL_PREFIX`, the variable for wrapping shell commands from Claude or the user that Claude Code runs.

**Comment 3: Bedrock credentials.** The author plans to use Bedrock. An API key could be passed in `AWS_BEARER_TOKEN_BEDROCK` from 1.0.51. For token refresh, 1.0.53 (July 18, 2025) offered two helper script settings. `awsCredentialExport` was the one for background operation with an STS-like response, while `awsAuthRefresh` served foreground operations like `aws sso login`.

**Comment 4: a later move to the SDK.** Claude Code's SDK could capture error logging as of 1.0.55. Tool confirmation with the `canUseTool` callback, and specifying env for the spawned process, came in 1.0.59 (July 23, 2025), which is past the current pin.

With the pin raised to 1.0.61, the revised command is:

```
claude -p --settings ci.json --system-prompt-file prompt.txt
```